Three Opus models, three Sonnet models, and one Haiku model can operate webpages in your own browser when Claude is hosted on Azure. The Opus options are Claude Opus 5.5, 5, and 4.8; the Sonnet options are Claude Sonnet 5.6, 5.5, and 5; the Haiku option is Claude Haiku 5.5. Together these seven form the Messages API model list for the browser use tool on Microsoft Foundry (hosted on Azure).